**dd-checklist: important notes**

Anthropic's dd-checklist skill (private-equity plugin, anthropics/financial-services repository) closes with four instructions for Claude. Items with priority P0 that are gating to the LOI (letter of intent) or close should be prioritized. Items where the seller is slow to respond should be flagged, since slowness may indicate issues. Data room contents should be cross-referenced against the checklist to identify gaps. The checklist should be updated as diligence progresses, because it is a living document.